Waiting for the next month is one way to regain API access after it pauses for spending reasons on Claude Models on Google Cloud (Anthropic managed). Requesting higher limits can restore access sooner, and it is also how to raise the ceiling. That ceiling is the monthly spend cap, which is attached to each of the Start, Build, and Scale usage tiers.